**One type becomes three: background on the `MessageParam` split in the Anthropic SDKs**

`MessageParam` is the SDK type that describes a message sent to Claude's Messages API. Earlier SDK versions used it for every role. The versions for API version `2026-10-21` define a type per role, `UserMessageParam`, `AssistantMessageParam` and `SystemMessageParam`, and give `BetaMessageParam` the matching `BetaUserMessageParam`, `BetaAssistantMessageParam` and `BetaSystemMessageParam`. On the wire nothing moves because of this split: the SDK sends the same fields and values as before. How much source code changes depends on the language.

**TypeScript (`@anthropic-ai/sdk` 1.0.0).** The former interface is now `UserMessageParam | AssistantMessageParam | SystemMessageParam`, and only types changed. Most code compiles untouched, because a literal such as `{ role: "user", content: "Hello, Claude" }` names its role. The per-role types let the system type be stricter: its `content` is a string or text blocks, plus `tool_addition` and `tool_removal` blocks in `beta`. A system message holding an image block stops compiling.

**Python (`anthropic` 2.0.0).** Plain dict literals need no change. The v1 `MessageParam`, however, was one `TypedDict` that code could call or inherit from, and in v2 it is a union. Calling or subclassing `MessageParam` or `BetaMessageParam` raises a `TypeError` at runtime, and a type checker flags the call.

```python
# v1 style: raises TypeError in v2
message = MessageParam(role="user", content="Hello")

# v2
message: MessageParam = {"role": "user", "content": "Hello"}
```

Annotations such as `list[MessageParam]` remain valid. For inheritance, use the type for a single role, such as `UserMessageParam`.